# Roles in a Claude for Government organization

Organization owners in Claude for Government manage people from the **Users** page of the organization admin portal. Every member of the organization is listed there, and an owner can adjust each person's role, seat tier and usage limits. The **Filters** control trims the list by role or by seat tier, and it can also bring deactivated accounts into view.

## What a role does

A *role* decides what someone may do in the admin portal and nothing more. The Claude models a person can reach, and how much they can use them, come from the person's *seat tier*. Promoting a colleague therefore gives them administrative powers but no extra models or usage.

## The three roles

| Role | Powers |
| --- | --- |
| User | Works with the Claude products and has no admin access |
| Owner | Opens the organization admin portal and manages the organization's users, seats and settings |
| Primary Owner | Has every Owner power, and can also grant or remove the Primary Owner role and change a Primary Owner's seat tier |

The list ends there: Claude for Government has no Billing role, Developer role or similar. At most three Primary Owners can be active in one organization.

## Tenant administrators

Tenant administrator is absent from the table because it is not an organization role. It is a separate membership at the tenant level, managed on the Admins page. A tenant administrator shares the two special powers of a Primary Owner, namely granting or removing the Primary Owner role and changing a Primary Owner's seat tier. The exception is an organization that manages its own billing account, where a tenant administrator cannot make those changes.